Reviewing a junior colleague's pull request for a Claude Code plugin, Tomasz spots this in the server configuration and wonders what else he should look for:

```json
{
  "headers": {
    "Authorization": "Bearer sk-abc123..."  // NEVER!
  }
}
```

That snippet is the example of a hardcoded token from the MCP authentication reference in the plugin-dev toolkit (anthropics/claude-plugins-official), which covers how plugins authenticate to Model Context Protocol servers. It appears on a list of six things developers must not do. They should never hardcode tokens in headers, commit tokens to git, or share tokens in documentation. They should not use HTTP instead of HTTPS, store tokens in plugin files, or log tokens or sensitive headers.

Tomasz can check the pull request against each item. The hardcoded line gets replaced with `"Authorization": "Bearer ${API_TOKEN}"`, which reads the token from an environment variable.